**Worked Example: Reflecting on a Finished AI Use Policy**

Consider a hypothetical learner, a songwriter named Imani, who has reached the "Putting It All Together" lesson in Claude Academy's AI Fluency for Creative Work course.

She has followed the course's analytical flow. First she articulated her practice, next she examined her work with the course's lenses, and then she applied Delegation and Diligence. As the flow intends, different pieces of her work ended with different outcomes.

For the exercise "Your Personal AI Use Policy", Imani pulled what she had built into one living policy. She decided what role AI plays across her modes of work, set disclosure commitments for each audience and listed the triggers that will make her revisit the document. After stress-testing it against three real situations, she signed it.

The lesson's reflection now puts two prompts to her.

The first asks which single decision in the policy would have been different, or missing altogether, without the analysis behind it. Imani picks her decision to keep AI out of writing lyrics while allowing it for organizing session notes. Without the analysis she would not have separated those two tasks.

The second sends her back to her Starting Position Snapshot, which holds her stance and a named concern. She notes what has changed in that stance and what has stayed the same. Then she judges how the policy treated the concern, choosing among three possibilities: it answered the concern, it managed it, or it drew a line for it. Her concern was losing her own voice in her lyrics, and she concludes that the policy drew a line.